**Choosing a metric for surviving reasoning**

What matters after repairing a harness is how many conversations hold on to their `thinking` blocks. A developer on Sonnet 5.5+ or Claude Fable 5.2, where the Claude API's preserved-thinking check invalidates reasoning that follows an edited turn, should therefore set aside the pass rate of individual requests. For every conversation, note two things: did it break, and which turn was the breaking one? That per-conversation count is the measure for judging the fix.